**The work order in self-hosted environments**

A work order is the signed, single-use token that authorizes spawning one runner in a Claude Code self-hosted environment (Team and Enterprise plans, public beta). The orchestrator reads the session creator's identity from it and passes the values to the `spawn-runner` hook, without checking the work order's signature itself. Its claims are trusted because of how it arrives: over the orchestrator's connection to Anthropic, which the environment secret authenticates.